**Auditing Claude's tagging before a stakeholder presentation**

Before sharing the results of a feedback analysis with stakeholders, a product manager will want to confirm that comments ended up under the right themes. That means seeing each tag that Claude assigned, catching items placed in the wrong category and spotting the edge cases. In a spreadsheet workbook that the Claude app generates from user feedback, this review happens in the theme classification tab.